Two real capabilities, search and product details, are enough to try out an agent from the open-source Claude for commerce blueprint on your own systems. Everything else that the agent could call can be a stub for the time being. A retailer whose order and fulfillment services are not yet connected can take this route. What it builds is a pilot: a partial implementation of the blueprint's backend interface.